# Troubleshooting: a deferred tool is missing from Claude API tool search results

**Symptom.** A tool is in your `tools` array, but Claude never calls it. The request uses the tool search tool on a Claude 4.5 or later model.

**Check 1: is the tool deferred?** A definition with `"defer_loading": true` at the top level, alongside `name`, `description` and `input_schema`, enters Claude's context only when a search discovers it. Until then Claude has not seen its definition.

**Check 2: what did Claude search for?** Look at the `input` of the `server_tool_use` block. The regex variant (`tool_search_tool_regex_20251119`) puts a Python `re.search()` pattern, capped at 200 characters, in `pattern`. The BM25 variant (`tool_search_tool_bm25_20251119`) puts a natural language query, capped at 500 characters, in `query`.

**Check 3: does any searchable text match?** Both variants examine four places: the tool name, the tool description, argument names and argument descriptions. A tool with an opaque name can still be found through its arguments.

**Check 4: for regex, try the pattern locally.** Letter case is not the cause, since matching ignores it. Wording and word order can be. This Python snippet approximates the match:

```python
import re

def hit(pattern, text):
    return bool(re.search(pattern, text, re.IGNORECASE))

hit("get_.*_data", "get_user_data")        # True
hit("get_.*_data", "get_weather_data")     # True
hit("get_.*_data", "fetch_user_records")   # False
hit("database.*query|query.*database", "Query the orders database")  # True
hit("weather", "Current Weather by city")  # True
```

The alternation in the fourth pattern accepts the two words in either order.

**Fix.** When none of the four fields contains the words being searched, revise the description or argument descriptions to include them.